**I'm putting together a little dashboard for our batch jobs. After a cancel, what tallies does the response give me, and does it include a link to the results?**

Both appear in the example response of the Claude API's beta Cancel a Message Batch endpoint. The `request_counts` object carries five tallies: `canceled`, `errored`, `expired`, `processing` and `succeeded`. In the sample they are 10, 30, 10, 100 and 50 respectively.

The link is the `results_url` field, which follows the pattern `https://api.anthropic.com/v1/messages/batches/{message_batch_id}/results`. For the sample batch it reads:

```
https://api.anthropic.com/v1/messages/batches/msgbatch_013Zva2CMHLNnXjNJJKqJ2EF/results
```

Your dashboard can show the `canceled` tally directly, but naming the specific canceled requests requires checking the batch's individual results.